# Design note: replaying Claude Fable 5.2 conversations across accounts

**Context.** A service stores conversations and may send later turns through a different account. Claude Fable 5.2 is offered widely. The ID `claude-fable-5-2` works on the Claude API (all customers), Claude Platform on AWS, both the Anthropic managed and Google managed forms of Claude Models on Google Cloud, and Claude in Microsoft Foundry, where it runs on Anthropic infrastructure. Amazon Bedrock offers it on the `bedrock-runtime` endpoint only, through an inference profile ID such as `global.anthropic.claude-fable-5-2`. The same Bedrock rule holds for Claude Mythos 5.2, with an ID such as `global.anthropic.claude-mythos-5-2`.

**Constraint.** Thinking blocks, the parts of an assistant turn that carry the model's reasoning, are tied to an account. A block from Claude Fable 5.2 or Claude Mythos 5.2 is usable only by the account that produced it or by a linked account. If some other account sends it, the API removes the block before the model gets it. The request goes through, so no error signals the loss.

**Decision.** Record the producing account with each conversation, and route follow-up turns through that account or one linked to it.

**Monitoring.** On the Claude API and Claude Models on Google Cloud (Google managed), send the beta header `thinking-binding-controls-2026-08-01`. The response then reports every dropped block in `input_transformations`, marked:

```
reason: "organization_binding_mismatch"
```

Log those entries to catch misrouted conversations. Those two platforms are the ones named for this report, so the recorded account remains the basis for routing everywhere.